**Questions and answers on controlling a live session in the Claude Agent SDK for TypeScript**

**Why would the compiler reject `effortLevel: 'max'` in `applyFlagSettings` when the value works at run time?**
The gap was in the type only. The runtime already supported `'max'`, and version 0.3.214 updated the TypeScript type of `applyFlagSettings({effortLevel})` to accept it.

**What happens when `set_permission_mode` receives a mode it does not know?**
Version 0.3.214 changed the answer to an error; earlier versions silently adopted the value. That release also made the `'manual'` alias valid at every ingress.

**After reloading plugins, how can a host confirm which plugin versions are active?**
It can read the `reload_plugins` response, which gained each plugin's manifest `version` in 0.3.214. The `plugins` entries in the `system/init` message gained the same value.

**Does an interrupt empty the queue?**
Not necessarily. Version 0.3.205 added `still_queued` to interrupt control responses, listing by UUID the queued async messages that will still run, and made `Query.interrupt()` return that receipt in typed form. A host can confirm support by finding the `interrupt_receipt_v1` capability in `system/init`.

**Can a file rewind leave some paths untouched?**
Yes. The rewind safety guards can refuse to restore or delete a path. Version 0.3.216 exposed the number of such paths as `skippedLinks` in `rewindFiles` responses. The count is optional, so code should allow for its absence.